**Q: `ant apply` just printed `refusing to apply` on the copilot-kit-ag-ui finance demo. What triggers that, and should Claude Code simply force it through?**

That message appears when a resource was changed or archived in the Console. In this quickstart from anthropics/claude-quickstarts, the resources that `ant apply --yes agents environments` provisions are the cloud environment and the `financial-assistant` Claude Managed Agent, defined by files in `environments/` and `agents/`.

Forcing should not be the first move. The quickstart's CLAUDE.md, the project file that guides Claude Code through setup, says to "show the user the reason before reaching for `--force`." So if Claude Code is running setup for you, expect it to surface the reason for the refusal before it turns to `--force`.